Misconfigurations and indicators of compromise in an organization's telemetry can be searched for by the kind of agent that also finds vulnerabilities in source code, according to Anthropic. A security team can schedule this search to match the cadence of its external attack-surface scan. Anthropic's post "Preparing your security program for AI-accelerated offense" includes the practice in its incident response advice under the label "Proactive hunting against your own environment."